**What would an investor relations team at a fund actually use Claude for?**

Anthropic's guide "The AI investment firm" covers this under the back office. It says investor relations and fundraising teams work with Claude on three kinds of work: drafting due-diligence questionnaires and investor letters, preparing for meetings, and producing materials. The guide breaks these into four main use cases. Claude drafts questionnaires from a governed answer bank, drafts investor letters and quarterly commentary, builds decks and factsheets, and prepares for meetings and handles investor requests. The materials named include factsheets, one-pagers, pitchbooks and annual-meeting decks.